# Timeline: One On-Call Kit Setup, Phase 0 to Phase 4

Anthropic's On-Call Kit (repository anthropics/oncall-kit) includes a fictional setup run for a web shop's checkout on-call channel. The run moves through five phases and takes about 2 hours of human time in total.

**Phase 0, Discover (about 10 minutes).** The channel's four connections are probed. The pager credential can read incidents, but listing services returns a 403. The failure is recorded as a gap rather than papered over. The output is `STACK.md`, the file that maps each capability, such as the pager or the log store, to a connected tool.

**Phase 1, Mine (about 40 minutes).** Sixty days of history supply 41 resolved incidents, of which 33 are mined and 8 are held out.

**Phase 2, Interview (about 20 minutes).** Paging thresholds are set: the mined suggestion for decline rate is accepted and the latency one is tightened. Both routing conflicts are resolved in favor of whoever actually responds, deploy windows are bound to the release channel, and the read-only guarantee is confirmed. The output is a completed `ONCALL.md`.

**Phase 3, Validate (about 30 minutes).** The 8 held-out incidents are replayed and graded, for an 87% pass rate. The one failure produces a proposed diff to the `card-declines.md` reference. The diff is applied, the gate passes, and results go to `replay-results.md`.

**Phase 4, Install.** Routines are pasted in order. Handoff (Monday 9am ET) comes first. Alert-watch follows, pointed at `#payments-alerts` in shadow mode, meaning that it posts to `#oncall-claude-review` for two weeks instead of the live threads. The paging routine is held back until after shadow. Status stays on-demand, the kit's default, so anyone asks in the channel.